A contractor moving a marketing team's bulk tagging job onto Google Cloud has updated the URL but left `$ANTHROPIC_API_KEY` in the authorization line. He wonders which credential belongs there now.

When a Message Batch is created on Google Cloud (Anthropic managed), the request authenticates with a Google access token. The curl example gets it from the `gcloud` command-line tool inside the header itself:

```bash
-H 'Content-Type: application/json' \
-H 'anthropic-version: 2026-10-21' \
-H "Authorization: Bearer $(gcloud auth application-default print-access-token)"
```

The `Authorization: Bearer` form looks like the Claude API example, but the value is the output of `gcloud auth application-default print-access-token`. The other two headers, `Content-Type` and `anthropic-version`, stay as they were. He sends these with his POST to the `claude.googleapis.com` address that ends in `/invoke/v1/messages/batches`.